**Q: I add a new tool definition halfway through a chat with Claude. A colleague says this affects "preserved thinking." Is that the thing where Claude thinks between tool calls?**

Your colleague is right about the effect, but you're describing a different feature. Thinking between tool calls, about each result before Claude acts, is interleaved thinking.

Preserved thinking governs whether Claude uses thinking blocks from earlier turns. Two conditions must both hold. The current model has to be able to read those blocks, and nothing that comes before them may have changed, which covers the system prompt, the tools and the earlier messages. Altering the tools that precede those blocks breaks the second condition, so Claude won't use that earlier thinking.